**Name the change: QuickDesign's edit-prompt principle**

"Same person, same outfit, same setting — now without the crystal in mouth" works better than re-painting everything in words, according to the QuickDesign skill (the `quickdesign` plugin in anthropics/claude-plugins-community). The line states what differs and leaves the rest to the reference image, because long descriptions of unchanged details work against that reference. What belongs in the prompt is the altered action, state or setting. The skill says this principle holds for Seedance and lists it among the gotchas for Nano Banana 2 (Gemini 2.5 Flash Image).